**We never built refusal handling for our Claude Opus 5 chatbot and it's been fine. Can that stay off the list for Claude Opus 5.6?**

Put it on the list. Planning for refusals, meaning cases where the model declines a request, and setting up a fallback is an item in the Claude Opus 5.6 migration checklist that has no exemptions by starting model. It applies to Messages API code coming from Claude Opus 5, Claude Opus 5.5, the older Opus models and the Sonnet models alike.

One related item matters to teams whose starting model is Claude Sonnet 5.5 or Claude Sonnet 5.6: they should replace any Sonnet model that they name as a fallback or as an advisor.